A school administration portal lets teachers submit grade spreadsheets and ask Claude to reorganize them. So far the developer has been copying cell values into the prompt as plain text, although what they want is for Claude to work on the teacher's actual workbook.

On Claude Platform, Agent Skills can take files as input. Skills are folders of instructions, scripts and resources that run in the code execution environment of the Claude Messages API, and `xlsx` is Anthropic's pre-built Skill for Excel. Supplying a file takes two steps. The portal first uploads the workbook with the Files API. It then references that uploaded file in the Messages request with a container upload block.

The same request still lists the Skill in the `container` parameter and includes the code execution tool in `tools`, because Skills require that tool. Any new workbook the Skill creates comes back as a `file_id` to download through the Files API.